A museum's visitor services lead asks for a monthly attendance graph in a workbook. The worry is a familiar one: a heading sitting on top of the bars, a key covering data, or missing scales along the edges.

Anthropic's xlsx skill, in the anthropics/skills repository, tells Claude to set several properties on every new chart made with the Python package openpyxl. `chart.roundedCorners` is set to `False`. `.overlay = False` goes on the legend and on each title given to the chart. Charts with axes, meaning not pie or doughnut charts, also get both axis `delete` flags set to `False`.

```python
chart.roundedCorners = False
chart.legend.overlay = False
chart.title.overlay = False
chart.x_axis.title.overlay = False
chart.x_axis.delete = False
chart.y_axis.delete = False
```

Without these settings, Excel may draw the title or legend over the plot, round the frame, or draw no axes.